**`showAICompanionInfo()`: an iOS alert for AI Companion features**

`showAICompanionInfo()` is a Swift example in the meeting-sdk reference of the Zoom plugin for Claude (`anthropics/knowledge-work-plugins`). Written for the Zoom Meeting SDK on iOS, it informs meeting users about AI Companion, Zoom's in-meeting AI features. The function checks `.smartSummary` and `.smartRecording` with `isFeatureAvailable`, collecting the labels "Meeting Summary" and "Smart Recording" for whichever are available. An alert titled "AI Companion" lists them, but only when the list is not empty.

```swift
// iOS: Show alert about AI features
func showAICompanionInfo() {
    guard let aiController = getAIController() else { return }
    
    var features: [String] = []
    
    if aiController.isFeatureAvailable(.smartSummary) {
        features.append("Meeting Summary")
    }
    if aiController.isFeatureAvailable(.smartRecording) {
        features.append("Smart Recording")
    }
    
    if !features.isEmpty {
        let message = "AI Companion features active: \(features.joined(separator: ", "))"
        showAlert(title: "AI Companion", message: message)
    }
}
```